Tagging a Claude Code plugin release so that dependents' version constraints can resolve takes one command, which derives the tag name from the plugin manifest. Move into the plugin's directory and make sure a remote called `origin` exists to accept the pushed tag. To preview the plan with nothing created, pass `--dry-run`:

```bash
claude plugin tag --dry-run
```

To create the tag and push it, run `claude plugin tag --push`.